**Q: "Progressive feature discovery" in the plugin-dev command guidance just means showing a tip after the command does its main work, correct?**

Correct. In the marketplace-considerations reference of the command-development skill (plugin-dev plugin, anthropics/claude-plugins-official), the sample Claude Code slash command runs its main functionality first and then shows a tip below a divider:

```markdown
💡 TIP: Did you know?

You can speed up this command with the --fast flag:
  /command --fast [args]

For more tips: /command tips
```

The tip does two things. It points to a further option, which in this sample is a `--fast` flag, and it directs the user to a `tips` argument for more tips. Here `/command` stands in for the name of the command being written. The pattern is part of the reference's advice on serving unknown users who get a command from a marketplace.